Literal wall-clock matching, the rule that cron schedules follow in Claude Managed Agents (beta) scheduled deployments, has two edge cases on daylight saving transition days. On a spring-forward day, a local time that does not exist, such as 2 AM, is not triggered. On a fall-back day, a local time that occurs twice fires twice. Where a missed or duplicate execution is unacceptable, either choose a time outside the 1–3 AM local window or set the schedule to UTC.